An associate wrote the background document on a company and wants to confirm that it holds enough material for the visuals before handing it over.

The initiating-coverage skill in Anthropic's anthropics/financial-services repository gives Task 4 (Chart Generation) an input checklist that runs before any charting. For Task 1, Company Research, it first confirms that the research document exists and then checks six topics:

- Company history and milestones, for charts 05 and 06.
- Management team and org structure, for chart 07.
- Product portfolio, for chart 08.
- Customer segmentation, for chart 09.
- Competitive landscape, for charts 16, 17 and 18.
- TAM sizing, the market size analysis, for chart 15.

These nine charts all draw on the research. If Task 1 is missing, the checklist directs that Company Research be completed first.